**Plant vocabulary in Claude for Manufacturing**

The `onboarding` skill in Claude for Manufacturing records what a plant calls its join keys and organizational units, for example job versus work order versus traveler, or cell versus line versus work center. The data-consolidate skill tells Claude to use those words in every output, reading them from the `Vocabulary` line of the `## Plant context` block for the relevant site. If no profile exists, Claude is told to use the canonical names, state that they are canonical rather than the plant's own, and ask once per session instead of re-asking for each output.